Weeks after a review file should have expired, an engineer at a bus-route planning service still finds a copy of it listed among the older versions in her AWS bucket. She suspects that expiry is broken.

This is normal for customer-owned storage on Amazon S3 in Enterprise Frontier Safeguards (beta), which keeps data in a bucket in your own cloud account. `ReviewExpiryDays` (Terraform: `review_expiry_days`) sets how many days pass before Safety Case files and your team's responses expire. Once a file has expired, been replaced, or been deleted, it stays as an earlier version for that same number of days again. At the default of 2,555, the earlier version remains for another 2,555 days. A summary's earlier version stays at most 3 days.

If she wants the file gone immediately, she deletes all of its versions.